Superiority and non-inferiority are the two study designs offered for sample size calculation in the clinical-trial-protocol skill, part of Anthropic's anthropics/healthcare repository. The skill defines superiority as "showing intervention is better than control" and non-inferiority as "showing intervention is not worse than control". Superiority is the default. The user's choice is requested with this line:

```
Your choice (superiority/noninferiority, default: superiority): ___
```